A developer helping her brother's bakery get an ordering app sees Claude going back and forth with a builder while the app is under construction. She wants to know which calls carry that conversation and how to pick them out from the rest.

The Caffeine connector for Claude groups its chat and session tools under the `caffeine_chat_` prefix. Caffeine is an AI app builder whose apps are refined by conversation, and Claude can follow its live build sessions. The tools include:

```
caffeine_chat_start_session
caffeine_chat_resume_session
caffeine_chat_detach_session
caffeine_chat_watch_session
caffeine_chat_send
caffeine_chat_reply
caffeine_chat_submit_form
caffeine_chat_session_status
caffeine_chat_session_transcript
caffeine_chat_tail
```

These ten are only part of the group, since Caffeine lists others with the same prefix, such as `caffeine_chat_list` and `caffeine_chat_url`. She can recognize any of them by the `caffeine_chat_` at the start of the name.